# Questions and answers: telling which MCP server served a tool in TypeScript Agent SDK hooks

**How does a hook learn which Model Context Protocol (MCP) server a tool belongs to?**
It reads `mcp_server` on its input. The value is an `McpServerProvenance` object, `{ name: string; source: string; built_in?: true }`, which names the server behind an `mcp__*` tool and says where the server's definition came from.

**Which hooks include it?**
Five hook inputs do: `PreToolUse`, `PostToolUse`, `PostToolUseFailure`, `PermissionRequest` and `PermissionDenied`. The `CanUseTool` options have the same object under the camel-case key `mcpServer`.

**Why is the field sometimes missing?**
Hook inputs and `CanUseTool` options both omit it when the tool doesn't come from an MCP server. Check the version too, since the type and the fields that carry it require Agent SDK v0.3.274 or later.

**Can `name` be matched to the server's status?**
Yes. It is the name the server is registered under, and `mcpServerStatus()` reports the same value. Use `source` rather than `name` for trust decisions.

**Why does one name look like `plugin:<plugin-name>:<server-name>`?**
That scoped form belongs to a server provided by a plugin, and its `source` is `plugin`.

**What do servers from `.mcp.json` and from the `mcpServers` option report?**
A `.mcp.json` server reports `project`. A server passed in the `mcpServers` option reports `dynamic`, except an in-process SDK server, which reports `sdk`.

**What does `built_in: true` mean?**
On a hook input, it means that the Desktop app or the VS Code extension started the session and identifies the server as its own. The field is optional and arrives only with Agent SDK v0.3.337 or later, a higher minimum than the rest of the type.